Before approving a new tool for her team's Linux workstations, systems administrator Ingrid wants a list of every place it touches on disk. For Claude Code on macOS and Linux, the install writes to these locations:

- `~/.claude/downloads/` receives the binary that the install command downloads.
- `~/.local/bin/` holds the `claude` launcher.
- `~/.local/share/claude/` keeps each version that gets downloaded.
- `~/.local/state/claude/` contains lock files.
- `~/.cache/claude/` is for staged downloads.
- `~/.claude.json` is the global config file, where the installer notes the install method.
- Shell startup files, such as `~/.zshrc`, gain a `PATH` line when the installer prints `Added to PATH`.

These are the defaults. Setting `XDG_DATA_HOME`, `XDG_STATE_HOME`, `XDG_CACHE_HOME` or `CLAUDE_CONFIG_DIR` in the shell sends some of these files elsewhere, so Ingrid should check whether her users set them.